**Where does my observability vendor's API key go when I set up Claude API OpenTelemetry export? I was going to stick it in the URL.**

Keep it out of the URL. Credentials for a destination, the Claude Console configuration that tells the API where and how to deliver spans, belong only in header values. Enter them under **Request headers**, which holds the headers that the Claude API sends with each request to your endpoint, for example your platform's API key header:

```
authorization: Bearer YOUR_OBSERVABILITY_API_KEY
```

After you save, the Console doesn't show the header values again. If you choose a listed platform under **Provider**, the Console asks for that platform's details, such as the API key, instead of **Request headers**.